`system.message` is one of the events that a client sends to a Claude Managed Agents session, the running agent instance. Events are the bi-directional messages of the product, and the client sends the `user.*` and `system.*` types. Sending `system.message` in the middle of a session has a restriction: it only works on a short list of newer models. The cma-primitives.md inventory in anthropics/launch-your-agent, refreshed on 2026-09-21, records this as a notable constraint.